The "Tool use with Claude" module belongs to the Claude Academy course "Claude with Google Cloud's Vertex AI." It has lessons on tool functions, tool schemas, handling message blocks, sending tool results, multi-turn conversations with tools and using multiple tools. Its last four lessons cover the batch tool, tools for structured data, the text edit tool and the web search tool, and a quiz follows them.